# Design note: delegating billing without adding Owners (Claude Enterprise)

**Goal.** The finance team needs to handle billing for our Claude Enterprise plan organization, and we would like to keep the number of Owners small.

**Approach.** Enterprise custom roles, the permission sets an organization defines for its members, can include admin permissions. Each admin permission gives access to a specific administrative area, for example billing, identity, or privacy, and it does so without making the member an Owner. We will follow the usual sequence for custom roles: create a "Finance admin" role with the billing permission, assign that role to the finance group, and then set each finance member's role to "Custom." From that point their access is governed entirely by the custom roles on their groups, so those roles must also grant the everyday capabilities they need, such as chat.

**Alternative considered.** The Owner access permission lets a custom role grant all of an Owner's admin permissions. That is broader than finance requires, so we are leaving it out of this role.

**Behavior to account for.** Admin permissions do not follow the precedence chain that governs capabilities. A capability such as web search must be enabled at the organization level and granted by a custom role, and the member can still disable it in their own settings. Admin permissions have neither an organization-level toggle nor a member setting in front of them. If a member's custom role grants the billing permission, that member has the access.

**Consequence.** Membership in the finance group and the contents of the "Finance admin" role are what we need to review, since no organization-wide toggle will hold the permission back.